When an MCP server sends an elicitation request (a request for user input) containing a `default` value to a client that was never updated to understand it, the client ignores that value. Client developers therefore face no forced upgrade and can add default support whenever they choose, and a working implementation showed that displaying defaults took about 10 lines of code. This gradual adoption path was set out in SEP-1034, the Model Context Protocol proposal on elicitation defaults created 2025-07-22. It has Final status, and changes made afterward are documented in the current specification and changelog.